Preparing a talk for a finance class, a lecturer wants a practitioner's view on what still holds AI back: the technology itself or the people using it. Charlie Flanagan, Chief AI Officer at the investment firm Balyasny Asset Management (BAM), gave an answer in his September 17, 2026 interview with Anthropic about Claude Fable 5. His view was that the limits are "really just our own imagination." His reason was that tools, data and models had reached a point where they can do real work for hours on end. From that he concluded that it is up to people to continue reimagining what is possible. Flanagan also made a prediction, saying the next 12 months would be "incredibly exciting." The lecturer can quote these remarks as one executive's opinion and forecast as of that date.